# How to Review a Custom Skill Before Handing It Over

The build-agent skill in Anthropic's Small Business plugin carries a file of known mistakes, gotchas.md. Four of its entries can be applied as review steps.

1. **Confirm that the skill is new.** Compare it with what the plugin ships. The file's example is a request to chase unpaid invoices, to which Claude should reply: "This is close to what `invoice-chase` already does. Want me to check whether it covers your case before we build something new?" Duplicates go unmaintained, crowd the router that selects skills, and compete with the shipped version for triggers.

2. **Read it in the owner's voice.** Replace generic business language with the owner's own words. A line about reconciling "revenue recognition variances against booked commitments" should become an instruction to match the carrier file against what's booked and flag anything off by more than USD 5. Unfamiliar vocabulary makes the skill seem to belong to someone else, and the owner then won't trust it unattended, which was the purpose of building it.

3. **Inspect each approval prompt.** "Ready to proceed?" asks for sign-off on something the owner cannot see. A useful prompt gives the count, the recipients, the amounts and the account the messages send from. After one vague approval goes wrong, all the plugin's gates lose credibility.

4. **Run it on the known case.** Use the task the owner completed by hand and present both outcomes. Without that evidence the owner checks the output manually each time, which saves nothing and ends in disuse. In the file's example, the skill found the same 6 discrepancies plus a 7th at USD 61, and Claude asked whether skipping it had been deliberate. Such a question is the way a missing rule gets added.